**Looking up a skill quickly at activation**

Fast lookup when a skill is activated comes from holding the parsed skills in memory, in a map whose key is each skill's `name`. Every entry in an Agent Skills client's map carries, at a minimum, two values read from the YAML frontmatter of `SKILL.md`, which are `name` and `description`, and one value describing where that file is, an absolute path stored as `location`. Together these three fields make up the minimal skill record.